Not every request, warning or question that Anthropic issues in Enterprise Frontier Safeguards (beta) becomes an object in your Case bucket. Those that do are stored at `review-notices/<id>.json` (the Amazon S3 path), have an `id` with the `rvn_` prefix, and stay exactly as first written because Anthropic never modifies them. A monitoring job that must see each of these messages, known as Safety Notices, should therefore get its list from the Safety Cases API, which includes every one.